Tomasz writes a mod for Claude Code, Anthropic's agentic coding tool for the terminal. His mod starts a small side job on the model, and he doesn't want that quick job to work as hard as the main session does.

Since Claude Code 2.1.318, a mod's `$.model.fork` takes an `effort` option. With it, a quick side job can run at `low` whatever effort the session uses, so Tomasz no longer has to let the session's level decide for the fork. He sets `effort` to `low` on the fork. To confirm what happened, he reads the result of the fork, because the result reports the effort that was sent.